The metrics JSON in the Claude Code ROI report generation prompt (claude-code-monitoring-guide repository) has nine top-level fields: `claude_code_sessions`, `total_cost`, `pull_requests`, `avg_session_duration`, `top_users`, `cost_per_pr`, `token_usage`, `tool_usage` and `tool_acceptance_rates`. The last three are nested objects, shown here with the shell escaping used in the command:

```bash
  \"token_usage\": {
    \"input_tokens\": 3245670,
    \"output_tokens\": 2156780,
    \"input_cost\": 32.46,
    \"output_cost\": 70.99
  },
  \"tool_usage\": {
    \"Edit\": 356,
    \"MultiEdit\": 128,
    \"Write\": 73,
    \"Read\": 892,
    \"Bash\": 204
  },
  \"tool_acceptance_rates\": {
    \"Edit\": 0.81,
    \"MultiEdit\": 0.92,
    \"Write\": 0.65
  }
```

All of these values are sample data, which a team should adjust to match its actual telemetry.